**Q: So I borrowed the `MemoryToolHandler` class from the Claude Cookbook, the first session saves notes nicely, and then the second session finds nothing in `/memories`. Where did the notes go?**

Check whether you created a second handler. `MemoryToolHandler` is that notebook's Python backend for the client-side Claude API memory tool (`memory_20250818`), and calling it without a `base_dir` creates a new temporary directory. A new `MemoryToolHandler()` therefore gives the agent a fresh, empty `/memories`. The context engineering demo uses this deliberately for its no-memory baseline. To carry notes forward, give the follow-up session the same storage backend as the earlier one:

```python
empty_memory = MemoryToolHandler()  # fresh, empty /memories

memory_s2 = run_research_session(
    S2_TASK,
    memory_handler=memory,  # SAME handler as Session 1
    max_turns=12,
    label="memory/s2-with",
)
```

Here `run_research_session` is the notebook's helper, `S2_TASK` is the follow-up prompt, and `memory` is Session 1's handler.